# The ant CLI and Claude Models on Google Cloud (Anthropic managed)

When the `ant` CLI calls Claude Models on Google Cloud (Anthropic managed), it authenticates differently from its usual routes. Neither `ant auth login` nor an API key is used. The CLI relies on Google Application Default Credentials, which you set up first.

Two identifiers follow, a project ID and a workspace ID. Each can be given as a flag or as an environment variable:

| Setting | Flag | Environment variable |
|---|---|---|
| Project ID | `--google-cloud-project` | `ANTHROPIC_GOOGLE_CLOUD_PROJECT` |
| Workspace ID | `--google-cloud-workspace-id` | `ANTHROPIC_GOOGLE_CLOUD_WORKSPACE_ID` |

Supplying these values doesn't guarantee that the CLI uses them. Four kinds of settings can take precedence: an API key, an authentication token, a configuration profile, and Anthropic's federation variables. An `ANTHROPIC_API_KEY` exported from `~/.zshrc` or `~/.bashrc` is an example of such a competitor. Leave competing settings unset before you run a command.

Verification is done with the status command, which prints the credential source that the CLI selected:

```bash
ant auth status
```

The setup is in effect when the `Google Cloud` row carries the `(active)` marker. If another source holds the marker, that source won. Developers who configured the project and workspace through flags should give `ant auth status` those same flags.

The command's purpose is to report which credential source and workspace were chosen, along with the active profile and the configuration directory paths. It performs no health check, so its exit status is not a result for a script to test.